**Q: Which comes first when moving a live Claude Enterprise MCP tunnel behind our HTTP forward proxy: blocking the direct route, or testing?**

Test first and block afterward. For a tunnel stack that is already running, ask your network team to keep the direct route to Anthropic open until the tunnel client's `doctor` check passes. That command shows how the client connects to Anthropic.

The order matters because a tunnel client that never received the forward proxy's address is still connecting directly. It looks healthy, and it even passes the Verify connection checks, but it loses its connection when the direct route closes. The result is the same whether your network team closes the route or the egress policy does, so hold both changes until `doctor` shows the forward proxy in use.